Two offerings share the name Claude Models on Google Cloud, and who manages them determines the Anthropic TypeScript SDK client. Google managed access uses `AnthropicVertex`. Anthropic managed access uses another client, which accepts a workspace ID through the `ANTHROPIC_GOOGLE_CLOUD_WORKSPACE_ID` environment variable or a `workspaceId` constructor option, and which comes from its own package:

```bash
npm install @anthropic-ai/google-cloud-sdk
```

This second client, currently in beta, is `AnthropicGoogleCloud`.